**Q: I believe Salesforce's `/queryAll` is just `/query` with deleted records included. Is that correct? And is there a way to see why a query is slow?**

That is correct, with one addition. `GET /queryAll` works the same way as `GET /query`, but its results include soft-deleted records (those with `IsDeleted=true`) and also archived records.

For a slow query, the Salesforce REST API reference in the salesforce plugin of Anthropic's claude-tag-plugins repository points to the `explain` parameter, which takes your SOQL statement:

```
GET /query?explain=<soql>
```

The response is the query plan, covering index usage, cost and cardinality. The reference suggests it for diagnosing slow or selective queries.